**Worked example: two date questions, two opposite verdicts**

In the end-to-end evaluation recorded in the July 2024 Claude Cookbook guide to retrieval augmented generation (RAG), Claude 3.5 Sonnet judged answers written by Claude 3 Haiku. It checked each Generated Answer against a reference, the Correct Answer, and replied within `<content>` tags: an `<explanation>`, then `<is_correct>` set to `true` or `false`. Two consecutive questions show how it treated dates.

*Case 1: general availability.* The reference gave two separate releases. Tool use became generally available on May 30, 2024, and Claude 3.5 Sonnet became generally available on June 20, 2024. The Generated Answer said that both arrived on June 20, 2024. The judge called this a critical factual error, because it erased the distinction between two releases with different dates. The verdict ended with:

```xml
<is_correct>false</is_correct>
```

*Case 2: regional launches.* The reference said that Anthropic launched Claude.ai and the Claude iOS app in Europe in May 2024 and in Canada in June 2024. The Generated Answer named no months, but it put Europe first and Canada second. The judge found it correct in substance, since the missing months did not change the sequence of events:

```xml
<is_correct>true</is_correct>
```

*Comparing the two.* Both answers fell short of the reference on dates, in different ways. The first stated something false by moving the tool use release from May 30 to June 20. The second stated less than the reference, yet everything in it was accurate, including the order of the Europe and Canada launches.